A consultant installs the same warehouse-layout agent for three clients. The first uses Anthropic's API directly, the second buys model access through a cloud account, and the third has built its own gateway. Her checklist has a single line, "model key", and it fits only the first client.

Self-hosted Claude Managed Agents names that item by its role: the inference credential, which your server holds to authenticate its model calls to the inference provider. Its form follows the destination of those calls. It can be, for example:

- a Claude API key, for the Claude API, which is the default provider;
- your cloud provider's credential, where the cloud options are Amazon Bedrock, Claude Models on Google Cloud (Google managed) and Microsoft Foundry;
- the token that your model gateway accepts.

She rewrites the line as "inference credential", with one value per client, given to the server. Applications and workers don't need it.